**No sale planned. I just want to see which of my Etsy listings actually make money today. Can the Claude plugin do that?**

Yes, through the `profit-by-listing` skill in the Sale & Profit Check for Etsy plugin, which is listed in the Claude marketplace. The skill shows profit and margin for each Etsy listing at its current price, calculated after Etsy fees and cost. Results are ordered lowest first, so the weakest earners appear at the top. It is meant for when a seller asks which listings make money or wants a margin report.